**We're picking between Anthropic's C# SDK and plain HTTP. My worry is that a typed client only ever covers what's documented. Is that a fair concern?**

The SDK isn't limited in that way. Its types exist to make the documented Claude API convenient to use: you fill in a class such as `MessageCreateParams`, pass it to `client.Messages.Create`, and get a `Message` back. Beyond that typed surface, the Anthropic C# SDK also supports working with parts of the API that are undocumented, and with parts that it doesn't yet support. Needing one of those isn't by itself a reason to rule out the `Anthropic` NuGet package.